**Running a prompt on a schedule**

To have a prompt run at times described by a 5-field cron expression, Claude in a TypeScript Agent SDK session uses the `CronCreate` tool. The expression follows local time. A one-time run comes from adding `recurring: false`, which fires the job a single time at the next match:

```json
{ "cron": "0 9 * * *", "prompt": "Summarize the test results", "recurring": false }
```

By default, a job created this way is scoped to the session.